**MCP servers can already send instructions. Why not put the whole workflow there?**

Size is the obstacle. As the Model Context Protocol (MCP) Skills Extension proposal, SEP-2640 (created 2026-04-23), explains it, server instructions arrive in the `instructions` field of the `server/discover` result, and that field is practically bounded in size. Complex workflows don't fit that model, and the proposal's example is the mcpGraph skill, which runs to 875 lines. This limit was one motivation for serving Agent Skills over MCP, where a skill is a directory of files with structured workflow instructions and each file is exposed as a resource. SEP-2640 describes the design as accepted, so rely on the current MCP specification for today's requirements.